**Confluence Cloud v1 group and user-search endpoints**

`GET /rest/api/group` lists the groups in Confluence Cloud, and `GET /rest/api/group/{groupId}/membersByGroupId` lists the members of the group identified by `groupId`. A third v1 endpoint, `GET /rest/api/search/user`, searches for users; it takes a `cql` parameter holding a query in CQL, Confluence's search query language. The confluence-api skill's endpoint reference in Anthropic's claude-tag-plugins repository gives this example query, where `~` is the contains or fuzzy operator:

```
user.fullname ~ "jane"
```